`medium` and `high` both serve as default effort levels on Claude Platform, so no single default covers every Claude model. The `medium` group holds Claude Haiku 5.5 and Claude Opus 5.5. In the `high` group are Claude Fable 5.1, Claude Sonnet 5.5 and, on the Messages API, Claude Fable 5.2. Switching from Sonnet 5.5 to Opus 5.5 with each at its default therefore moves effort from `high` to `medium`.